**Q: If I only ask growth-pulse "What's selling," I assume I get just product numbers rather than the whole report. Correct?**

Correct. The growth-pulse skill in Anthropic's Small Business plugin tells Claude to give owners the slice they asked for and not to force the full pulse on a narrow question. "What's selling" gets product performance only. The other variants work the same way. "How did the campaign do" gets campaign return plus the sentiment check. "How's the pipeline" gets funnel conversion and stalled deals only, and "Are we getting reviews" gets sentiment only. Asking "Where should I spend next month" brings channel trend and campaign return, with the report's three recommended actions weighted toward budget.